**I've been hunting for a raw-response method in the Anthropic Ruby SDK so I can log request IDs. Where is it hiding?**

Ruby does this job with middleware. It's the one Anthropic SDK where you read a successful call's request ID through middleware instead of a raw-response accessor or a property on the response object. The same middleware is how you read other response headers, for example `anthropic-workspace-id` or `anthropic-organization-id`.

Failures work differently. When the Claude API returns an error response, the Ruby SDK error exposes the ID as `request_id`, so you can take it from the error you rescued. A full logging setup therefore has two paths: middleware for successes and `request_id` for error responses.